**Q: Can I fix a typo or nudge something in Claude Design myself, without prompting Claude every time?**

Yes, you can edit a Claude Design artboard, the area of the canvas that holds a screen, by hand:

- Click an element to select it.
- Double-click text to retype it.
- Drag an element to move it.

The toolbar lets you add text, notes, shapes and new artboards, and Properties shows the settings for whichever element you selected. Your edits save as you make them, so there is no Save button to press. Your product's real components appear exactly as they are in your code, so to change one of those, ask Claude.